Comparing a setting's present value to its recommended value needs no human input on certain claude.ai Security posture controls (a control is one recommended setting or practice). The comparison runs as a check, and its outcome becomes the control's result unless someone's attestation is in effect. An attestation is a statement that a person records about how the organization stands. Controls rated this way are called automatic controls, and `sso_enabled` is one of them.